The `speed` parameter and the `fast-mode-2026-02-01` beta header are the two fast mode settings to strip from a Messages API call that should run Claude Opus 5.6 at standard speed. The parameter is named `Speed` in the C# and Go SDKs. The header only needs removing if your code sends it. What remains is a request body with no speed setting:

```json
{
  "model": "claude-opus-5-6",
  "max_tokens": 4096,
  "messages": [{ "role": "user", "content": "..." }]
}
```